A network engineer at an airline is reviewing a proposal to let staff query a private crew-scheduling server from claude.ai. She asks which side starts the connection and where traffic gets decrypted.

In a Claude Enterprise MCP tunnel, which reaches a private Model Context Protocol (MCP) server, the connection begins inside the airline's network. The tunnel client, `tunnel-client`, uses a connect token to open outbound connections to Anthropic and then stays connected. When a member uses the connector, Claude's request arrives encrypted at the tunnel client, which hands it on, still encrypted, to the proxy, `mcp-proxy`. The proxy decrypts it, compares the hostname with its routes (each route points to one MCP server's internal URL), and forwards it to the matching server. The server's response goes back to the proxy, then travels encrypted through the tunnel client to Claude.